**Our admin controls plugins and hasn't turned on the Marketing one. Am I stuck waiting before I can build a campaign brief in Claude Cowork?**

You don't need to wait. The Marketing plugin is optional for this task. It offers `/campaign-plan` as a ready-made starting structure, but if your admin manages plugins and it isn't available yet, skip that step. A plain prompt works without it. Give Claude access to a folder holding your strategy notes, brief template and brand guidelines, then ask it to turn the notes into a formatted brief with objective, audience, key message, channel plan, timeline, and success metrics, and to build a short kickoff deck from that brief.